A developer on an e-commerce support bot is choosing timeouts for the call that renews each shop's Claude credentials, and considers reusing a 60-second default with slow retries.

Anthropic's full refresh sample for Linked billing in Claude Platform OAuth (beta) uses much tighter limits. In Python:

```python
import httpx2  # comes with the Anthropic SDK

REQUEST_TIMEOUT = httpx2.Timeout(10, connect=2)
SECOND_REQUEST_DEADLINE_SECONDS = 4  # keep this under the 10-second read timeout
```

It waits up to 2 seconds to reach `auth.claude.com` and 10 seconds for an answer. A second request goes out only within 4 seconds of the first.

The 4-second limit does two jobs. A used refresh token is replaced, and resending it after 30 seconds ends the connection, so the retry needs time to arrive inside that window. The limit also falls inside the 10-second wait, so a request that timed out is never sent again.